`user_input`, found under `web_fetch.url_sources` in the `anthropic_beta_bedrock_agent` resource of the Anthropic Terraform provider, sets whether URLs in the text of user messages may be fetched by the `web_fetch` tool. The resource describes a Managed Agents agent on Amazon Bedrock. Two values exist: "all", the default, and "none". Each is written as a nested attribute.

```terraform
url_sources = {
  user_input = { all = {} }
}
```